**Question:** I switched on **Check files** and my server returns `deny`. Why would an upload still go through?

**Answer:** **Check files** is only one of the conditions. For the file checks beta in Claude Enterprise, your AI security server's verdict decides the fate of a covered claude.ai upload when all of these hold:

- **Check files** is on.
- **Enforce verdicts** is on.
- The upload is outside shadow mode.
- The upload is inside the rollout percentage.

**Limit by role** applies to file checks as well. Go through those five settings in your Inference hooks configuration, and confirm too that the upload is a type that file checks cover, since not every upload is.